Writing alert text for a drone mapping company's operations channel, a developer wants each `503` from the Claude setup job to hint at where to look. The job edits two lists, repositories and plugins.

Those lists belong to a Claude Tag Bundle, managed through the Claude Tag API, which is in beta for Claude Enterprise organizations only. The cause of a `503` depends on the list. On repositories, GitHub failed or refused Claude's requests, or Anthropic couldn't complete a check. On plugins, Anthropic couldn't read the list or complete a check.

Only the repositories alert needs a GitHub hint. If that `503` persists, someone should check that no GitHub organization in the Bundle blocks Claude's GitHub App, for example with an IP allowlist. Both alerts should also say to read the list again, because the change might have been stored.